# How to add descriptions and constraints to a structured outputs schema in the Claude Java SDK

The Claude Java SDK derives the JSON schema for structured outputs from your class. Two annotation libraries let you enrich it: Jackson and Swagger Core (OpenAPI 3).

1. **Describe the class** with Jackson's `@JsonClassDescription`.
2. **Describe individual properties** with `@JsonPropertyDescription`, which works on fields and on getter methods.
3. **Constrain by type** with Swagger's `@ArraySchema` and `@Schema`.
4. **Pass the class** to `outputConfig`.

```java
import com.fasterxml.jackson.annotation.JsonClassDescription;
import com.fasterxml.jackson.annotation.JsonPropertyDescription;
import io.swagger.v3.oas.annotations.media.ArraySchema;
import io.swagger.v3.oas.annotations.media.Schema;

@JsonClassDescription("One published article")
static class Article {
    @JsonPropertyDescription("The headline of the article")
    public String title;

    @ArraySchema(minItems = 1)
    public List<String> authors;

    @Schema(format = "date")
    public String publicationDate;
}
```

Here `minItems = 1` asks for at least one author, and `format = "date"` applies a string format to `publicationDate`. Calling `.outputConfig(Article.class)` on `MessageCreateParams.builder()`, for example with `Model.CLAUDE_OPUS_5_6`, derives the schema and validates it locally.

That local check has a limit. It catches constraint keywords that aren't supported, but it leaves their values unexamined. A `"format"` value outside the supported list might be accepted locally and then rejected when the Claude API validates the schema, so send a real request after changing a constraint value.

The two libraries can overlap. Where a Jackson annotation and a Swagger annotation both set one schema field, Jackson wins, so make the edit on the Jackson annotation when both are present.